**Where does `/plugin-dev:create-plugin` stop and wait for me?**

At five decision points. This eight-phase workflow for building Claude Code plugins, from Anthropic's plugin-dev plugin, tells Claude to wait for the user at each of these:

1. After Phase 1 (Discovery), to confirm the plugin's purpose.
2. After Phase 2 (Component Planning), to approve the component plan.
3. After Phase 3, to proceed to implementation.
4. After Phase 6 (Validation & Quality Check), to fix issues or proceed.
5. After Phase 7 (Testing & Verification), to continue to documentation.

Phases 4, 5 and 8 are not followed by one of these listed decision points.